The Sales plugin is one of the plugins in Anthropic's GitHub repository anthropics/knowledge-work-plugins. It is primarily designed for Cowork, Anthropic's agentic desktop application, though it also works in Claude Code. Its scope is the whole sales day: prepping calls, summarizing and following up, researching accounts, working deals, reviewing pipeline and writing the forecast.